Can a single service call Claude for both ZDR-eligible and ineligible customers? It can, provided it decides the workspace for each request from your zero data retention (ZDR) eligibility results. With Claude Models on Google Cloud (Anthropic managed) or Claude Platform on AWS, the request itself says which workspace it uses. With the Claude API, the service holds one credential per workspace, such as a service account's federated token. Before switching, find out which resources are workspace-scoped, because the service can't reach some of them from its previous workspace.